**Q: Do I have to sit and watch Claude Cowork while it works, or can I go do something else?**

You can do either. Claude Cowork, where you delegate complete multi-step work to Claude, supports two ways of working. In the first, you work alongside Claude and provide input on the task. In the second, you let tasks run on a schedule while you put your attention on other priorities. The choice depends on what you want from a particular piece of work: stay involved when you have something to contribute, and use a schedule when you would rather spend that time elsewhere. For work that repeats, Cowork lets you set up recurring tasks that run automatically at the times you prefer.